`products`, `start_date` and `end_date` are optional fields on the `claude_insights_report_triggered` activity in the Claude Compliance API (`GET /v1/compliance/activities`). `products` is an array of the product surfaces a Smart Report (an aggregate usage analysis) was scoped to, for example "chat", "cc" for Claude Code, or "cowork". An empty array means the report covers all products. `start_date` is the first day and `end_date` the last day of the range the report covers, both as ISO 8601 dates, when specified.